**Q: Coming from plain chat requests, I'm used to sending the model and system prompt every time. Do Claude Managed Agents sessions repeat them too?**

In the minimal PHP flow they don't. You state the name, model, system prompt and tools once, when creating the agent, which is a reusable, versioned object:

```php
$agent = $client->beta->agents->create(
    name: 'Test Writer',
    model: 'claude-opus-5-6',
    system: 'You write unit tests.',
    tools: $tools,
);
```

Here `$tools` is your array of tool definitions. The `$client->beta->sessions->create()` call that follows points at that agent and at an environment instead of restating those settings. Store `$agent->id` and reuse it, keeping `agents->create` in setup code, outside the request path. A session can override the settings for itself alone with the `agent_with_overrides` form of `agent`.